**Top-level `await` and direct TypeScript execution in a fresh agent project**

An agent script that uses top-level `await` and runs straight from a TypeScript file depends on two pieces of setup. In a new project for the TypeScript Claude Agent SDK, top-level `await` comes from `"type": "module"` in `package.json`, written by `npm pkg set type=module`. Direct execution comes from tsx, installed as a dev dependency. The full sequence, starting from an empty folder, is:

```bash
npm init -y
npm pkg set type=module
npm install @anthropic-ai/claude-agent-sdk
npm install --save-dev tsx
```